**Model access on a custom role**

Model access is the part of a Claude Enterprise custom role's Models tab where each Claude model is turned on or off for that role. Two limits apply. Models disabled at the organization level appear in the list but can't be enabled for the role until they are turned on in Organization settings > Models. Haiku models are always on and can't be disabled. The tab is reached by opening or adding a role under Organization settings > Roles.